One terminal, reserved for the server, is how a developer works with a self-hosted Claude Managed Agents server through the `ant` CLI. Claude Code and `docker compose` stay out of it, since both read the setting that aims `ant` at the server. Opening a fresh terminal means applying that setting once more. It holds the URL given earlier to `cma-server-admin login`, and its name is `ANTHROPIC_BASE_URL`:

```bash
export ANTHROPIC_BASE_URL=https://cma.example.com
```